Six weeks before a launch, a product marketing manager named Ines has a signup target and a budget approved, but nothing written down about who to reach, where, or when.

The `/campaign-plan` command in Anthropic's Marketing plugin generates a full campaign brief with objectives, channels, content calendar and success metrics. In the example workflow from the plugin's README, the user supplies four things: a goal, an audience, a timeline and a budget range.

```
> /campaign-plan
Goal: Drive 500 signups for our new product launch
Audience: Technical decision-makers at enterprise companies
Timeline: 6 weeks
Budget range: $20,000-$30,000
```

The README says the brief that comes back covers objectives, audience segmentation, key messages, channel strategy, a week-by-week content calendar and KPIs (key performance indicators) to track. Ines fills the four lines with her own numbers and audience.